A developer who decodes a Google identity token on Cloud Run, Cloud Functions, App Engine, Compute Engine or GKE with Workload Identity finds the service account represented by a long string of digits. Google never reuses that number, and it is opaque: no stable prefix exists in it to match on. The digits are the service account's unique ID, carried in the token's `sub` claim. When the token is used for Workload Identity Federation (WIF) to obtain Claude API access, the Anthropic federation rule should compare `sub` in full. The readable address travels separately, in the `email` claim.